**`distinct_user_count` in Get Skill Usage**

`distinct_user_count` is a number on each row returned by the Claude API's Get Skill Usage endpoint (`GET /v1/organizations/analytics/skills`, Claude Enterprise plan, `read:analytics` scope). For a single-day request made with `date`, it is the number of distinct users who used the skill on that day. In date-range mode, which `starting_date` enables, the value is recomputed as an exact distinct count over the whole window and is never a sum of per-day values. Only explicit activations of the skill, by the model or through the user's slash command, count as use.